`user.interrupt` has two forms that stop the agent's turn in a Claude Managed Agents (beta) session: one with no `session_thread_id`, and one whose `session_thread_id` names the primary thread. A thread is a context-isolated event stream within the session, and a dynamic workflow run has threads of its own. If the interrupt names one of those run threads, it stops nothing. Even the two working forms affect only the agent's turn and end no run.